**A 55,700-token opening request against a 50,000-token trigger**

About 55,700 tokens went into a first Messages API request, more than the 50,000-token trigger allowed, so compaction at a token threshold ran. Caching was off, a single tool was defined but `tool_choice` was `none`, effort was `high`, thinking was adaptive, and `prefix_mismatch_behavior` was `"error"`. These were the conditions of Anthropic's test of edits after a compaction, run on November 9, 2026, on Claude Opus 5.5 and Claude Fable 5.2.